Consider a support question in a Claude app's test set that the app fails once and then passes when the eval runner tries it again. Both tries are added to the cost of the run regardless of how the case is graded. As for the grade, the case goes down as a fail unless the eval's owner has decided on different treatment. The name for this default is strict per-attempt scoring.